**Can `section` be a strict enum?**

*I'd like my parser to throw on any Security posture `section` it doesn't recognize. The Compliance API's set is fixed, isn't it?*

It isn't fixed. More values can be added, so treat an unknown `section` as a section of its own instead of throwing. The 10 values that a control's `section` can hold now are:

- `identity_access`
- `data_privacy`
- `capabilities`
- `connectors_integrations`
- `chats_desktop_mdm`
- `cowork_admin_console`
- `cowork_desktop_mdm`
- `claude_code_admin_console`
- `claude_code_managed_settings`
- `healthy_adoption`

If you define an enum for these, give it a fallback that keeps the raw string. A control that arrives with a new value then appears under its own group, rather than crashing the parser or being merged into an existing section.